**Do I need Workday or Slack hooked up before the employment-legal plugin is any use?**

No. The employment-legal plugin in Anthropic's claude-for-legal GitHub repository can work with three kinds of systems: an HRIS, meaning a human resources information system (Workday, BambooHR, Rippling, ADP), document storage (Google Drive, SharePoint, Box), and Slack. None of them is required. Its cold-start-interview skill has Claude tell the user, "You don't need all of these. Core features work with file access alone." A feature that depends on a missing connector falls back to a manual method instead of failing silently. Leave tracking is the example the skill gives: with no HRIS, it runs from a local register.